**Keeping one voice across video segments**

When a UGC (user-generated content) video is generated in several segments, the speakers in them should all sound like the same person. Chaining text-to-speech, a voice clone and lipsync is the wrong tool for that, according to the QuickDesign skill in anthropics/claude-plugins-community. The skill's voice-continuity reference directs Claude instead to a parameter built into Seedance 2.0 R2V (reference-to-video), called `audio_urls`. From the QuickDesign command line, the same feature is reached through the `--reference-audio` flag.